A lapsed Sentry OAuth grant can make the next morning's scheduled triage run fail, and an operator would rather hear about it beforehand. The Sentry triage quickstart (`managed-agents/sentry` in anthropics/claude-quickstarts) addresses this in the production notes of its `skill.md`. One webhook can carry two subscriptions: `session.status_idled`, used for delivering the report to Slack, and a second event that gives early notice of the lapsed grant held in the Managed Agents vault. That second event is `vault_credential.refresh_failed`.